**Q: I'm new to Claude Tag and keep seeing the phrase "agent identity." What does it mean?**

Agent identity is Anthropic's name for the access model that Claude Tag uses. Claude Tag is a "multiplayer" AI experience: Claude sits in a shared channel alongside many people at once, rather than chatting with one person. In a single-player setup, you connect your own accounts and the assistant acts on your behalf. Under agent identity, Claude instead gets its own accounts for the tools it uses. An admin sets those accounts up, and they are tied to the workspace rather than to any one individual. The practical effect is that permissions move from per-user to per-channel.